Harm to a mark's reputation is dilution by tarnishment, while harm to its distinctiveness is dilution by blurring. A party accused of dilution may have defenses in non-commercial use, fair use, news reporting or comparative advertising. Claude works with this distinction and these four defenses when triaging a trademark dilution question under `infringement-triage`, a skill belonging to the ip-legal plugin in Anthropic's claude-for-legal repository.